Organization-scoped keys change what a Rust program sends to the Claude API. If the API key in use with the beta Anthropic Rust SDK is a personal key or a service account key scoped to the organization, the request should also identify a workspace by its ID. The SDK allows the workspace to be selected per request, and the ID travels in the `anthropic-workspace-id` header.